**Q: What does the "Identity provider" dropdown on the Client authentication tab mean? Is that where my customers log in?**

It isn't about customer login. On a Linked billing (beta) app in the Claude Console, **Identity provider** is the issuer that signs the tokens your back end presents. AWS, Google Cloud, and Kubernetes are typical examples.

Pick yours if it appears there. To add one, click **Register a new issuer**, complete the fields, and click **Register**. You aren't limited to the providers Anthropic lists: any OpenID Connect provider can be registered as a federation issuer through Workload Identity Federation. After choosing the issuer, you set which of its tokens match and save.